**Q: If a fold stays worse in the single-agent-loop-kit, I figure you revert it and forget the attempt. Is there more to it?**

There is more. A fold replaces a subagent with a skill and tools in the main agent, and when the result is still worse, Anthropic's single-agent-loop-kit recommends three things: revert, keep the subagent, and change its verdict from `fold` to `as-tool`. In the kit, subagents that earn their own context are kept and called as tools. The attempt is also recorded. You write down which tasks the fold lost on, because that is useful to whoever tries again after a model upgrade. The person makes the final call on the revert.